**Q: I set `padding` to 2 on my Claude Code status line, but the text sits more than two characters from the edge of my terminal. Why?**

The `padding` value isn't measured from the terminal edge. In the Claude Code `statusLine` setting, this optional field adds extra horizontal spacing, counted in characters, on top of the spacing the interface already applies. It therefore controls relative indentation rather than an absolute distance. With a value of 2 you get the built-in spacing plus two more characters:

```json
{
  "statusLine": {
    "type": "command",
    "command": "~/.claude/statusline.sh",
    "padding": 2
  }
}
```

The default is `0`. If you omit the field, the status line content gets no extra spacing, but the interface's built-in spacing still applies.